**Walkthrough: the Triple Whale components behind a complex analysis**

Suppose a brand wants to know where to scale its marketing spend. Triple Whale, an ecommerce analytics company whose default agent model was Claude 3.7 Sonnet according to Anthropic's case study, has components for each part of such work.

**Choosing a strategy.** The Step Planner, powered by Claude, works out the optimal analytical strategy for each business question, so that the analysis takes the appropriate approach.

**Dividing the work.** The Deep Dive Agent Swarm is a multi-agent orchestration system. It splits a complex analytics task into sub-agents that run in parallel and draw on specialized tools, among them TextToSQL, code interpreter, vision analysis, web search, MMM and forecasting.

**Correcting course.** The case study says Claude detects anomalies in the swarm's work and refines its approach mid-analysis. It can move to a different analytical method or recalibrate parameters to get the most from each tool, and no person has to step in.

**Combining results.** Claude synthesizes the output of the tools into findings.

**Presenting the answer.** Insights come out in three formats simultaneously. The brand gets text analysis, data visualization, and interactive data presentations made with React components.

**Acting on it.** The case study reports an outcome for a question of this kind. One Triple Whale customer followed an agent's exact recommendation to scale specific areas of marketing spend and recorded its highest revenue day ever, beating the previous record by $200,000. The case study does not say which agent produced that recommendation.